`aws-external-anthropic:AssumeConsole` controls entry to the Claude Console on Claude Platform on AWS, and a principal without it cannot open the console. The managed IAM policy `AnthropicFullAccess` includes the action by way of its `aws-external-anthropic:*` wildcard. `AnthropicLimitedAccess` includes it as well, but only under a condition. An administrator can also grant the action directly in a custom policy.